# Prototyping with and without a design system in Bolt: a comparison

Bolt is StackBlitz's vibe coding tool, which runs on the Claude Agent SDK. Anthropic's case study of Bolt contrasts prototypes made without a company's design language against those made after the company's design system has been indexed in Bolt.

| | Without the design system | With an indexed design system |
|---|---|---|
| Starting point | At most companies, design material is scattered | The user selects the design system and prompts Bolt |
| Appearance | Generic | Follows the company's actual components, typography and spacing |
| Engineer's role | Rewrites the prototype entirely | Intended to connect business logic to the components and ship almost as-is |

The scattering in the first case takes a typical form: a Google Doc for typography; Figma files, Storybook instances and GitHub repositories for components; and perhaps a wiki or one engineer's memory for spacing and layout guidelines. The case study treats this as a major barrier to enterprises adopting AI development tools, since the prototypes become throwaways. "Oftentimes if you just use Bolt, it doesn't have any idea about your company's design system," said Dominic Elm, Founding Engineer at StackBlitz.

In the second case the agent also inspects what it built in a review loop. Elm compared the step to the way a developer would check output against a Figma file.

Shipping a prototype almost as-is is the intention as Elm described it. He said StackBlitz's goal is to bring product managers and designers into the development lifecycle so that they can contribute to production code, and he called that "the holy grail for almost everyone."